**Description tuning in skill-creator**

Description tuning is the part of the skill-creator plugin for Claude Code that works on when a skill activates. It generates two kinds of prompts: should-trigger prompts, where the skill ought to be invoked, and should-not-trigger prompts, where it ought to stay out. The plugin measures the hit rate across them and proposes edits to the skill's description when the skill activates on the wrong requests.